A team making an online course platform has an agent draft lesson handouts. An editor reads each draft, lists what is missing ("no practice questions", "no summary"), and pastes that list back into the chat for another attempt. The copying and pasting has become the slowest part of the pipeline.

With an outcome in Claude Managed Agents (beta), that feedback loop runs inside the session. The team writes the editor's expectations as a rubric, a markdown document of criteria, and sends it in a `user.define_outcome` event. A grader, provisioned automatically, evaluates the handout against the rubric.

What the grader returns is an explanation. It either summarizes which criteria passed or failed, or confirms that the artifact satisfies the rubric. That feedback is handed back to the agent for its next iteration, so the agent learns which criteria it missed without anyone relaying the notes.